Long-horizon tasks, multi-repo work, parallel agents and their surrounding infrastructure were grouped into a single topic area for Anthropic's developer event in Tokyo on 10 June 2026. The common theme is how teams operate Anthropic's Claude Code at scale. The Code with Claude Tokyo page labels this area Claude Code, one of three it lists.